**Listing and deleting Bedrock memory stores in Go**

Listing memory stores and deleting one each have a dedicated response type in the beta Bedrock namespace of anthropic-sdk-go. A GET on /v1/memory_stores brings back a `*pagination.PageCursor` of `anthropic.BetaManagedAgentsBedrockMemoryStoreListItem`. A DELETE on /v1/memory_stores/{memory_store_id} brings back `*anthropic.BetaManagedAgentsDeletedMemoryStore`, whose name omits "Bedrock". Go programs reach these through `List` and `Delete` on `client.Beta.Bedrock.MemoryStores`.

```go
var params anthropic.BetaBedrockMemoryStoreListParams
stores, err := client.Beta.Bedrock.MemoryStores.List(ctx, params)

var body anthropic.BetaBedrockMemoryStoreDeleteParams
deleted, err := client.Beta.Bedrock.MemoryStores.Delete(ctx, memoryStoreID, body)
```